# Decision Guide: Designing Zoom Webhook Subscriptions

The Zoom plugin in Anthropic's `knowledge-work-plugins` repository (`partner-built/zoom-plugin`) includes a webhooks subscriptions reference that helps settle three design questions. A subscription links a list of Zoom event types to an HTTPS endpoint that receives real-time notifications.

## One subscription or several?

More than one subscription can be created. The reference gives four reasons to do so:

- Different events need to reach different endpoints.
- Production and development endpoints should be kept separate.
- Subscriptions should be organized by event type.
- Events must be routed to different microservices.

## Which skill chain fits the job?

Webhooks are commonly combined with the Zoom REST API in what the reference calls skill chains. It lists three: REST API → Webhooks, Webhooks → REST API, and Users API → Webhooks. The direction of the arrow is easiest to see by comparing the last two.

If the goal is to download a recording once it is complete, choose Webhooks → REST API. The application waits to receive an event and then fetches the details.

If the goal is user lifecycle tracking, choose Users API → Webhooks. The application creates a user and subscribes to user events such as `user.created` and `user.deleted`.

## Which scope does the app need?

| Operation | Required scope |
|---|---|
| View webhook settings | `webhook:read:admin` |
| Modify webhook settings | `webhook:write:admin` |

An app that looks at webhook settings needs the read scope, while one that changes them needs the write scope.